Under-reporting an Anthropic RBAC role's effective access happens when code enumerates per-feature grants, such as `chat`, and overlooks rows that cover many features at once. The fix is to count each such row as granting all of the product-feature entitlements within its coverage. The public-beta Anthropic Terraform provider gives this warning in its `anthropic_rbac_role_permissions` documentation, and the rows concerned are the blanket modes `capability_access_all` and `capability_access_all_ga`.